**I've been assuming the Fellow.ai integration for Claude only does transcript search. Is that all it covers?**

No, that is one of three uses. Fellow.ai's listing in the Claude marketplace says that Fellow connects Claude to your meeting ecosystem and lets you search transcripts, pull key insights from meeting summaries, and track action items. All three work through natural-language queries, meaning you ask in ordinary words. A project lead, for example, might ask for the main points from a meeting's summary and then ask about the action items. The listing opens its description with the claim "Access your meeting knowledge instantly."